Hours of debugging have gone into a filter at an indie e-bike maker. It is meant to catch security sign-off records from Claude, yet it has never matched anything. The company isn't on Claude Enterprise.

The filter may be fine, because there is nothing for it to find. The records are Security posture activities: entries in the Compliance API's Activity Feed made when someone attests to a recommended security control (records how the organization stands on it), changes that attestation or clears it. For an organization on any plan besides Claude Enterprise, the feed records none of them. A Claude Console organization gets none either.

Check the plan and the organization type before rewriting the filter. Activities are recorded when the organization is on Claude Enterprise, has Security posture available, and has a parent organization with the Compliance API enabled.